**Question from someone porting the markup to a template engine**

*I searched the Claude button HTML for an image URL and found none. How does the logo get in, and which attributes do I carry over?*

The logo is drawn in the HTML itself. Anthropic's samples for both Claude Platform OAuth (beta) buttons, sign-in and Linked billing, place an inline `<svg>` inside the `<a>` element, before the words:

```html
<a class="claude-button" href="/auth/claude">
  <svg xmlns="http://www.w3.org/2000/svg" viewBox="0 0 24 24" width="20" height="20" aria-hidden="true">
    <!-- logo <path> -->
  </svg>
  Sign in with Claude
</a>
```

Carry over `width="20"`, `height="20"`, the `viewBox` of `0 0 24 24` and `aria-hidden="true"`. Since the element holds the logo, the button needs no Anthropic host in your Content Security Policy.